A front-end designer for a cosmetics shop is planning an animation in which product cards fill in piece by piece while the assistant works. Her backend colleague asks a second question: where does the customer's cart reach the agent?

Their app uses `shopping_agent_sdk`, the Claude Agent SDK runtime of the shopping agent in Anthropic's `anthropics/commerce-agents` repository, and it differs from the repository's Messages API runtime on both points. UI arrives after the turn: presentation payloads are collected on the toolset and returned in `result.ui`, and there is no partial-card stream. The designer gets the cards once the turn has finished. There is also no Session context block. The profile, saved memory and cart arrive in the result of the `get_preferences` tool, and two tool descriptions are adapted to say so.